**Does sending bytes through `body=` matter for the `anthropic` 1.x upgrade?**

*We use `client.post` on the Anthropic Python client and pass an already encoded payload as `body=`. Anything to worry about going from 0.x to 1.x?*

Yes, raw `bytes` passed as `body=` is one of the patterns affected by the `anthropic` Python SDK upgrade. It applies to `client.get`, `client.post`, `client.put`, `client.patch` and `client.delete`.

The bytes can reach the argument in three recognizable ways: a `b"..."` literal, the result of an `.encode()` call, or a variable that holds bytes. The last one is easy to miss in a text search, so follow each `body=` value back to where it is created. Also confirm that `client` is the Anthropic client, since similar calls on a client for another service are unrelated.